**Where to set `ANTHROPIC_PROFILE`, `ANTHROPIC_CONFIG_DIR` and federation variables for Claude Code**

`ANTHROPIC_PROFILE`, `ANTHROPIC_CONFIG_DIR` and the Workload Identity Federation variables let Claude Code use Anthropic profiles or federation credentials in sessions that support them. Set them in the shell or service that starts Claude Code. Do not place them in the `env` block of server-managed settings (fetched from Anthropic's servers) or endpoint-managed settings (deployed through MDM or managed settings files). When connecting directly to `api.anthropic.com`, Claude Code looks for these credentials before either block applies and can miss values defined there.